**`components` on a Plugin object: list of strings, or something richer?**

It is an array of objects. In the example Plugin that the Plugins API's Create Plugin endpoint (`POST /v1/organizations/plugins`) returns on success, the entry carries three keys, `description`, `name` and `type`:

```json
"components": [
  {
    "description": "description",
    "name": "review-pr",
    "type": "skill"
  }
]
```

That entry describes a skill named `review-pr` inside a Plugin named `code-review-helper`, so a component's `name` is separate from the Plugin's own `name`. The Plugins API is offered to Claude Enterprise organizations only. It is not available to Claude Platform (Claude Console) organizations or to organizations with HIPAA readiness enabled.